**Run, render, inspect: the closing sequence of a claude-api skill eval**

By the end of `/claude-api build-eval`, the user holds inputs they have reviewed, a grading method they have validated, a runnable script and a baseline number. Three actions close the work, and they are taken without waiting for a request.

*Run.* The baseline is measured on the complete input set, against the model the user cares about. A pilot run over part of the set does not qualify. A pilot that already covered all cases can be reused.

*Render.* A Node builder converts the flow directory into a report:

```bash
R="<base directory>/shared/evals/report"
B="$R/build-report.mjs"; [ -f "$B" ] || B="$R/build-report-lite.mjs"
node "$B" .claude/hillclimb/<flow>/
```

The full builder is used when it exists, and the lite builder stands in otherwise.

*Inspect.* The lite report asks for little: correct variant and case counts in the header, and numbers in all per-variant columns. The full viewer adds checks on its Summary chart, diff drawers, Eval table and Transcripts tab.

The Transcripts tab shows how much the full viewer relies on the runner. Its display depends on the format emitted by the runner's trace writer, so at least two examples should be opened. In a correct one, the system prompt is a collapsible card, user and assistant turns occupy distinct bubbles, and tool calls and their results have cards of their own. A single mass of text, absent turns, or `{"type": "tool_use", ...}` printed literally means that the trace writer must be fixed and the report rebuilt.